The motivating example in the Claude Cookbooks embeddings guide is a small demonstration of semantic search with Voyage AI. It starts from a sample corpus of six documents and converts each into an embedding vector. A query is embedded as well, and a nearest neighbor search in the embedding space finds the most relevant document. For the query "When is Apple's conference call scheduled?", the search correctly returns the 5th document, which gives the schedule of Apple's conference call.